Agent memories in Managed Agents on Amazon Bedrock (Claude API beta) are kept in a container that carries a name of your choosing. Connecting that container to a session is done in the session's `resources[]`, where you refer to it by its unique `id` (`memstore_...`). The container is called a memory store, and its object type is `memory_store`.